Subframe, a plugin in the Claude marketplace, is a visual design tool built on HTML and CSS. It is used to design or redesign app screens for mobile and desktop, as well as websites. The listing for the plugin claims that the resulting designs reflect the taste of the person using it, and contrasts them with what it calls "generic AI slop."